Anthropic-managed infrastructure, reached through AWS, became a way to use Claude on May 11, 2026. A developer authenticated with IAM, was billed by AWS, and called native AWS endpoints for tool use, code execution, Agent Skills, and Claude Managed Agents. The full Messages API, Files API, and Message Batches API were reachable the same way. The product that combined these was named Claude Platform on AWS.